**Retrieving the two best-matching chunks**

Getting the two text chunks most relevant to a question, in order of relevance and each with a cosine distance score, is the last of five Retrieval-Augmented Generation (RAG) steps in Claude Academy's "Claude with Amazon Bedrock" course. The question has already been turned into a vector named `user_embedding`, and the chunks sit in a vector store named `store`. One Python call to the `search` method of the course's custom `VectorIndex` class does the retrieval:

```python
results = store.search(user_embedding, 2)
```